**Q: Most common ways an API integration breaks?**

Anthropic's October 2025 article "How to integrate APIs seamlessly" opens with three. The first is authentication tokens that expire during critical workflows, which triggers 401 errors (the HTTP status for an unauthenticated request) that cascade through your services. The second is rate limits that silently throttle requests, so the symptom shows up as timeout failures downstream. The third is schema changes in third-party APIs, meaning changes to the structure of their data, which break production integrations without warning. Anthropic says these failures cost teams hours they can't afford.